**Is it true the social-content-engine calendar only plans about a month out unless there's a reason to go further?**

Yes. The social-content-engine skill in Anthropic's Small Business plugin defaults the calendar's horizon, the stretch of time it plans ahead, to 30 days. Claude extends it to 60 or 90 days only when the owner has a dated reason, and the skill names three examples: a seasonal push, a launch and a trade show. An owner preparing for a trade show on a set date has grounds for the longer horizon. An owner with no such date ahead stays on the 30-day default.